Capitec began 2026 convinced that AI could change how its engineers spent their time, moving the balance away from support and toward product development. The South African bank chose six experiments to find out how. None of them could start until it had answered a harder question: how a bank could let a model near its production systems without risking a database-driven outage.